Writing test cases for a multiplayer board game with built-in video chat, a QA tester has covered the player who presses "Leave." He is unsure whether moving from the game table to a different level, without pressing that button, needs its own cleanup check.

It does. The Unity Lifecycle Workflow in the Zoom plugin's Video SDK skill (partner-built, in the anthropics/knowledge-work-plugins repository) ends with this step: "Cleanly dispose resources on leave or scene switch." Disposal therefore has two triggers, leaving the session and switching Unity scenes. The final flowchart stage names what is disposed: the wrapper, which is the layer through which the Unity app uses the Zoom Video SDK, together with its resources.

```mermaid
flowchart TD
  G[Leave session] --> H[Dispose wrapper/resources]
```

The tester writes two cases, one for leaving and one for a scene switch, and each confirms that disposal took place.